A 61% cut in chart review time is the headline number in one of Anthropic's healthcare case studies for Claude. The people who benefit, in Anthropic's summary, are primary care clinicians, who can shift time away from documentation and toward their patients. Anthropic's healthcare solutions page attributes this result to Elation Health, which achieved the reduction by using Claude.